Words like "approve," "authorize," "ratify," "adopt" and "elect" on an agenda or slide signal that a resolution is being proposed to a board. Spotting that approval language is one of four extraction jobs, alongside listing agenda items in sequence, noting expected votes, and recording referenced exhibits (management presentations, financial reports, legal memos, valuations). All four are assigned to Claude by the board-minutes skill, which Anthropic publishes as part of the corporate-legal plugin in its claude-for-legal GitHub repository.